**Q: I ran the baseline evals in the StockPilot workshop and got around 71% with several failures. That's expected rather than a broken install, right?**

Yes, the StockPilot workshop says to expect about 71% from this command:

```bash
uv run evals --agent before
```

It runs all 12 eval tasks against the original agent, locally on the raw Messages API, in about 9 minutes with no deploy needed. The expected results are specific. F1, the daily low-stock sweep, fails on wall budget. F2, the promo reorder with forecast, fails with "confidence stated qualitatively". F3, the batch low-stock alerts, comes back PASS-SLOW, and R2 usually fails. The workshop presents these as the problems you are about to fix.